**Managing closure sets in Zoom Contact Center**

A closure set is created in the Zoom Contact Center API with `POST /contact_center/closures`, whose operation ID `closuresSetCreate` uses the plural "closures". The update and delete operations use the singular: `closureSetUpdate` is PATCH and `closureSetDelete` is DELETE, both on `/contact_center/closures/{closureSetId}`. Fetching one set is GET on that path (`getAClosureSet`), and listing closures is GET on `/contact_center/closures` (`listClosures`). The Zoom plugin's endpoint inventory groups all five under the Operating Hours tag.